`ANTHROPIC_FEDERATION_RULE_ID`, `ANTHROPIC_ORGANIZATION_ID`, `ANTHROPIC_SERVICE_ACCOUNT_ID` and `ANTHROPIC_IDENTITY_TOKEN_FILE` configure Workload Identity Federation, preferred over a stored API key, for a GitHub Actions job running the `ant` CLI's `ant apply`. The identity must reach the organization and workspace in `claude-lock.json`. With `id-token: write`, the job requests an OIDC token for audience `https://api.anthropic.com` and saves it to the token file.

```yaml
permissions:
  id-token: write
env:
  ANTHROPIC_FEDERATION_RULE_ID: fdrl_...
  ANTHROPIC_ORGANIZATION_ID: 00000000-0000-0000-0000-000000000000
  ANTHROPIC_SERVICE_ACCOUNT_ID: svac_...
  ANTHROPIC_IDENTITY_TOKEN_FILE: /tmp/gha-jwt
```